On Microsoft Foundry and on the Claude API alike, fine-grained tool streaming works with the Messages API for all models. The feature reduces the time until the first fragment of a large tool parameter arrives, because the server does not buffer or validate the input before sending it. To use it, a developer sets `eager_input_streaming` to `true` on a user-defined tool and enables streaming. Accumulated fragments may form partial or invalid JSON, so parsing needs a guard.